Safety Case files are Safety Cases that Anthropic can write to a bucket in your own cloud account. They are another way to read and respond to cases, alongside the Safety Cases API, a beta part of the Compliance API. Field names match the API's, but the set of fields differs. A file has no `type` or `organization_id`. It does have three fields that the API lacks: `schema_version`, `transcripts[].object_key`, and `derived_data_object_keys`.